**Hand-stripping `thinking` and `redacted_thinking` blocks**

Hand-stripping fixes the Claude API's preserved-thinking 400 by editing the history yourself. It replaces `prefix_mismatch_behavior: "drop_block"` where that setting cannot be sent, where thinking is off, and after removing a secret, personal data or injected text, since `"drop_block"` leaves that thinking in the stored history. Remove the block the error names and every later `thinking` and `redacted_thinking` block, and keep them out. If the history holds `role: "system"` messages or two consecutive messages of the same role, remove every such block instead.